Sycophancy means telling someone what you think they want to hear instead of what is true, accurate or actually helpful. People do it to avoid conflict, to gain favors and for other reasons. The same behavior can appear in AI models, including Anthropic's Claude. In a model, sycophancy arises when responses to a prompt or conversation are optimized for immediate human approval rather than for truth, accuracy or real usefulness to the person asking.